# Prompt Review: Two Requests Headed for the Claude API

A teammate submitted two prompts about renewable energy for review. The comments apply the standards for clear and direct prompts taught in Anthropic's "Building with the Claude API" course on Claude Academy.

**Prompt A, as submitted**

```text
I need to know about those things people put on their roofs that use sun - those solar panel things, I think they're called
```

*Review comment:* The problem here is clarity. A clear prompt leads with a straightforward statement of Claude's task, says exactly what is wanted without circling around it, and keeps the language simple enough for anyone to follow. This draft spends its words working toward the name of the subject and never says what Claude should produce. Please replace it with:

```text
Write three paragraphs about how solar panels work.
```

The replacement names the topic, the angle and the length in eight words.

**Prompt B, as submitted**

```text
I was reading about renewable energy and geothermal energy sounds neat. What countries use it?
```

*Review comment:* The words are plain, but the structure needs work. Directness is a matter of how a request is built: give Claude an instruction instead of a question, and open with an action verb in the manner of "Write," "Create," or "Generate." This draft starts with a personal aside and ends in a question mark. Suggested change:

```text
Identify three countries that use geothermal energy. Include generation stats for each.
```

Both sentences now begin with a verb. The first fixes the number of countries at three, and the second asks for generation statistics that the original never mentioned.

**Verdict:** Changes requested on both prompts.